The Flipsnack connector is a listing in the Claude marketplace that links Claude to a user's Flipsnack account. Flipsnack is a platform for digital flipbooks, and the connector works on the flipbook collections held in that account. From Claude, a user can find collections, create them, update them, share them, embed them and get analytics for them. Using the connector requires admin access to a Flipsnack workspace, and that workspace must be on a paid plan.